The wage-hour-qa skill in Anthropic's employment-legal plugin (repository anthropics/claude-for-legal) tells Claude what to do when a question names no jurisdiction. Claude is to ask, or to answer for the state with the most employees and note that it has done so. For a question about a specific employee, the jurisdiction is where that person works. For a policy question, Claude is to pick out the jurisdictions in the employer's footprint, its list of states and countries with employees, that are most likely to be the most restrictive on the issue, and research those.